A museum-guide app's developer copies a 400 message that appeared during a replay against Claude Sonnet 5.5, then searches the saved results file for that exact sentence. The stored error text is worded from the same parts but is not the line the server sent.

That is intended. The replay tool, `drop_block_probe.py`, tests preserved thinking, the Claude API check that each replayed `thinking` block matches the system prompt, tools and messages recorded in its `signature`. In `error` mode a mismatch fails the request with a 400.

For the conversation check's own 400s, the probe's `--json` output stores a reconstruction of the error's fixed form: the block path, the fixed clause and the first-changed-message diagnostic. It never stores the server line itself. The developer reads those three parts to locate the failing block and the first message that changed.